# Worked example: retrieving a figure after Claude Science app access has ended

Priya used the standalone Claude Science app on her Mac under a Team plan. Her organization doesn't allow adding app work to Claude, and since December 16, 2026 the app can no longer open it (the date for Enterprise is January 8, 2027). She needs one figure for a talk. Her work wasn't deleted: files the app saved to projects are ordinary files on the computer or server where it ran.

In a terminal she searches the **orgs** folder for one word from the file's name. The command works on Mac and Linux:

```
find ~/.claude-science/orgs -iname "*figure*"
```

Each match prints as a path, which she pastes into **Go > Go to Folder** in Finder. On Windows she would paste `%USERPROFILE%\.claude-science\orgs` into File Explorer's address bar and search for `*figure*`. Had she chosen another data location, she would search its **orgs** folder too.

Several matches appear, because every version is a separate file with a name like `v1a2b3c4d_Figure2.png`. A data table she renamed in the app doesn't turn up under its new name, so she searches for `*.csv` instead. Renamed files may keep their old names here, and names drop accented and non-English letters.

Priya copies what she needs without moving, renaming, or editing the originals. She also keeps the whole Claude Science folder and asks her admin to allow adding work, an option that a small number of organizations don't have yet because of their data and compliance configuration. If it's allowed later, she can still add everything. The exception is organizations with HIPAA compliance enabled, which can't add work after March 31, 2027. This search method doesn't recover chats.